**Q: I'm signed in to Claude Code with my subscription, but I also have an API key exported in my shell. Which one does it actually use?**

The API key wins. When the `ANTHROPIC_API_KEY` environment variable holds a key, Claude Code ranks it above an authenticated subscription. This ordering is deliberate and is not a bug: it exists so that you have flexibility in how you authenticate. The consequence is that usage is billed at API pay-as-you-go rates to the account that owns the key. If you want your subscription to be the active method, leave `ANTHROPIC_API_KEY` unset, and run `/status` inside Claude Code to see which method is in effect.